Can an automated safety pipeline at Anthropic ever cause an entry in an organization's Access Transparency record? It can in exactly one case: when content is preserved, meaning kept beyond the standard retention window. Preservation ordinarily follows human review, but the event is written no matter whether a person or a pipeline started it, because it reflects a change in the content's retention state. Its type in the Compliance API Activity Feed is `cmek_preserve`, which is distinct from the `anthropic_access` type reserved for human views.